`SCHEME_PREFIX` is the case-insensitive pattern `[a-z][a-z0-9+.-]*:` that Anthropic's example URL check for Claude's beta browser toolset uses to detect a scheme at the start of a `navigate` URL. When nothing matches, the check prepends `https://`. It then replaces each `\` with `/` before parsing, since a browser reads a backslash as a slash in a web URL. The check is an example, not a production policy. The Python SDK version looks like this:

```python
SCHEME_PREFIX = re.compile(r"[a-z][a-z0-9+.-]*:", re.IGNORECASE)

with_scheme = url if SCHEME_PREFIX.match(url) else f"https://{url}"
parts = urlsplit(with_scheme.replace("\\", "/"))
```